# Dynamic workflows in Claude Managed Agents

Dynamic workflows are a capability of multiagent sessions in Claude Managed Agents (beta). With them enabled, an agent can write a *workflow*: a program that runs many agents in phases and combines what those agents return. The server executes the program in the background, and one such execution is called a *workflow run*. Because the server carries the run, the agent that started it is free to continue with other work or to end its turn while the run proceeds.

The feature fits any agent that uses other agents, and any job made of many pieces. Typical cases are a review of hundreds of documents, a cross-check of many sources, and one step repeated over many items. Compare this with a roster, the list of agents that a coordinator delegates to directly. When a job has more pieces than the roster can run at once, the roster has to work in batches, while a workflow run finishes the pieces without batching.

The setting lives in the agent's top-level `multiagent` field:

```json
{"type": "multiagent_20261001", "workflows": {"type": "enabled"}}
```

A line in the agent's `system` prompt tells it when a task calls for a run.

Claude Code has a feature with the same name, its own dynamic workflows, reached through its `Workflow` tool. That is a separate feature. The configuration above belongs to the Managed Agents agent that you create through the Claude API.

Cost needs planning. Each agent that takes part in a run consumes tokens, so any session whose agent has workflows enabled needs a session budget, set through the `budget` parameter of `sessions.create()`.